A nurse on a night-shift break is thinking of asking Claude for a bucket list app, but she suspects she'll get a bulleted list or a mock-up that does nothing when pressed.

What Claude actually builds from a described concept is a fully interactive application: browsable, clickable and styled to the design standards the person set. Claude Academy's bucket list example shows the level of detail. The app filtered experiences by category across Wonder, Adventure, Craft and Achievement. A toggle switched between the Browse and My List views. Each card displayed a timeframe and a relative cost. Clicking a card added it to the list, and the saved count updated automatically.

To get something comparable, she describes her concept, the look she wants and the features to include.